**Q: I'm writing instructions for staff. Where do they click to sign in to a managed MCP server in Claude Desktop, and is the limit still two minutes?**

It depends on the version. In Claude Desktop 20.3155.0 or later, users open **Plugins**, click **Add** next to the server under **From your organization**, and have 30 minutes to finish in the browser. Before 20.3155.0, they click **Connect** under **Plugins > Your plugins > Show all** and have 120 seconds. No browser window opens until that click.

A server that already has a stored token connects at launch, with nothing to click.

One 120-second limit holds in every version: it applies to a sign-in that an administrator starts from a test in the in-app configuration window.